**When the sandbox fails to start but the Bedrock session exists**

A Claude Managed Agents session on Amazon Bedrock (beta) can be created even though its sandbox, the place where built-in tools run, never came up. The opening messages that the session accepted survive that failure, and they should not be resent. This happens because the create request only attempts the sandbox start and returns without waiting on it. The behavior applies to sessions that have an `s3_mount` or `s3_object` resource and whose `POST /anthropic/v1/sessions` request included `initial_events`.